**Reference card: API listings that supply claude.ai project IDs**

The project tag endpoints for claude.ai projects are in beta (beta header `ce-project-tags-2026-10-09`) and work with project IDs. Three API listings supply IDs in bulk. Classic projects and projects in the new projects experience are the two kinds of claude.ai project.

| Listing | API | Projects returned | Scope | ID field |
|---|---|---|---|---|
| Get Chat Project Usage | Claude Enterprise Analytics API | Classic projects with chat activity in the requested period | `read:analytics` | `project_id` |
| `GET /v1/organizations/analytics/projects` | Claude Enterprise Analytics API | New-experience projects with activity in the requested period | `read:analytics` | `project_id` |
| List projects | Compliance API | Every project, including deleted classic projects and never-used projects | `read:compliance_user_data` | `id` |

**Turn the API on first.** A scope is only half of the requirement. The first two rows need the Analytics API turned on, and the third needs the Compliance API turned on.

**Call both Analytics listings for a mixed organization.** Each covers one kind of project, so an organization that has both kinds gets a partial list from either call alone.

**Read the right field.** Code that switches from the Analytics API to the Compliance API must change from `project_id` to `id`.

**Isolate the Compliance scope.** `read:compliance_user_data` lets a key read all of the organization's chats, files, and projects. Put it on a separate key, and leave it off the key that sets project tags.